**When a resend is refused but the customer stays linked**

A second or third resend of an already replaced refresh token is rejected, yet the customer's connection (the link between their Claude organization and your user profile) survives as long as the request lands within 30 seconds of the replacement. The same holds for a very young token: if it had existed for less than 30 seconds when a refresh replaced it, even the first resend in the window fails without ending the connection. In both situations, the error that `auth.claude.com` returns under Linked billing (Claude Platform OAuth, beta) is `invalid_grant`.